**When the model check passes**

The model check, part of preserved thinking on the Claude API, passes in two situations. In the first, the model now reading a replayed `thinking` block is the same model that produced it. In the second, the reader belongs to a fixed set of other models that read the producer's blocks. Claude Fable 5.1, for instance, reads thinking produced by Claude Opus 5 and Claude Fable 5. The Preserved thinking page lists the pairings under "Which model switches keep the reasoning on the Claude API".